**Copying old tool definitions into a new agent**

*I'm assembling a Claude agent from snippets in older repos: the text editor tool plus a couple of other Claude tools. Can I paste the definitions unchanged and point them at a newer model?*

Check the versions first. When you combine the text editor tool with other Claude tools, make sure the tool version matches the Claude model you are calling. The version is the dated string in the definition's `type` field. Text editor versions have been tied to model generations: `text_editor_20250124` was optimized for Claude Sonnet 3.7, and `text_editor_20250429` was released for Claude 4.

This definition works with `claude-opus-5-6`:

```json
{
  "type": "text_editor_20250728",
  "name": "str_replace_based_edit_tool"
}
```

Also account for the additional token usage of every tool in the request.